# Worked example: free editing with two off-limits directories

A TypeScript application built on the Claude Agent SDK should let Claude edit a project without prompts while keeping its file tools away from two places: the project's own `secrets` folder and the `/secrets` directory at the root of the disk.

```typescript
import { query } from "@anthropic-ai/claude-agent-sdk";

async function main() {
  for await (const message of query({
    prompt: "Help me refactor this code",
    options: {
      permissionMode: "acceptEdits",
      disallowedTools: ["Edit(/secrets/**)", "Edit(//secrets/**)"]
    }
  })) {
    if ("result" in message) {
      console.log(message.result);
    }
  }
}

main();
```

The mode is set at query time through `options.permissionMode`. Python code does the same with `ClaudeAgentOptions(permission_mode=...)` passed to `query()` from `claude_agent_sdk`.

Consider four things Claude might attempt.

1. **Edit a source file in the project.** `acceptEdits` auto-approves file edits, and filesystem operations such as `mkdir`, `rm` and `mv`, inside the working directories. The edit goes ahead.
2. **Edit a file in the project's `secrets` folder.** The first deny rule matches, since one leading slash in `allowedTools` or `disallowedTools` means a path within the session's working directory. The call is denied.
3. **Write under `/secrets` on disk with a file tool.** The second rule matches, since `//` marks an absolute path. This is denied as well.
4. **Run a script that opens a file under `/secrets` itself.** The `Edit` rule covers Claude's file tools only. If the script is allowed to run, it can write there.

To handle the fourth case for sandboxed commands, turn on Bash sandboxing and add the path to the `denyWrite` setting.